History from a completed graded task stays with the session in Claude Managed Agents, a beta feature. A developer whose agent has just been through its last grading pass has two ways forward in that same session: continue it conversationally, or start a new rubric-graded goal. The record of the prior outcome is kept in both cases. The point at which these two choices open up is the end of the final outcome evaluation.